For a greeting-card generator, four-line rhymes hardly seem to need any reasoning, so its Ruby author tries to switch that step off on Claude Sonnet 5.6 with `thinking: { type: "disabled" }`. The Claude API answers 400. Lowering the effort and retrying gives the same result, and so does a small thinking budget.

On Claude Opus 5.6, Claude Sonnet 5.6 and Claude Opus 5.5, thinking is always on. `{ type: "disabled" }` returns a 400 at every effort level, and a thinking budget returns a 400 as well. Two equivalent forms are valid in the Anthropic Ruby SDK: omit `thinking`, or send `{ type: "adaptive" }`. Here is the first, on Claude Opus 5.6:

```ruby
message = client.messages.create(
  model: :"claude-opus-5-6",
  max_tokens: 16000,
  messages: [{ role: "user", content: "Write a four-line birthday rhyme." }]
)
```

The depth of thinking on these three models is controlled with `output_config.effort` instead.